After a weekend market, a candle seller opens Instagram to a long pile of responses under his own posts. Some people want prices, some are complimenting him, one is unhappy, and he cannot remember which ones he has already answered.

The Saypage plugin for Claude includes a skill called `comment-replies` for this. According to the plugin's marketplace listing, the skill answers the comments on the user's own Instagram posts with Saypage. It fetches the comments, skips the ones already answered and sorts the rest. The categories include keyword requests, buyers, questions, conversation, criticism and praise. In the seller's case, people who want to purchase are separated from people leaving compliments, the complaint falls under criticism, and anything he replied to earlier is left out.